**A new version of one of our plugins lists extra websites. Is there a record in the Claude Compliance API of those sites being approved?**

There is: `claude_plugin_listed_web_request_sites_accepted`. The activity is recorded when an admin accepts the new sites in a plugin version for the organization, so that Claude can reach them. The acceptance it describes is an admin's, made on behalf of the organization.

To retrieve only these events, filter the compliance activities endpoint by that type, and keep paging until `has_more` is `false`:

```
GET /v1/compliance/activities?activity_types[]=claude_plugin_listed_web_request_sites_accepted
```